Did an engineer need to rename environment variables, swap SDKs, or edit request headers and API endpoints after Anthropic's names and URLs changed on September 16, 2025? No: all four stayed the same, and existing integrations went on working untouched. The event behind the new names and addresses was the unification of Anthropic's developer offerings under the Claude brand.